**Checklist before I register a homemade CA for a tunnel?**

*Our security engineer minted a CA with `CA:TRUE` and says that's enough for MCP tunnels. Is it?*

`CA:TRUE` is one item of several, and its `BasicConstraints` extension must also be marked critical. For MCP tunnels on Claude Platform (research preview), verify that a CA certificate from your own PKI:

- is one PEM-encoded certificate, no larger than 8 kB
- has a `SubjectKeyIdentifier` extension
- lists `keyCertSign` in `KeyUsage`
- is within its validity period
- uses RSA 2048-bit or larger, or ECDSA P-256 or larger
- carries a SHA-256 or stronger signature

Then upload it with `POST /v1/tunnels/{tunnel_id}/certificates`. If you let the setup component generate certificates instead, it meets these rules automatically.